The export merger at a custom print shop joins two data sources and occasionally writes the same key twice in a record or drops a column it considers redundant. The merged access records then refuse to verify. `axt-verify`, Anthropic's open-source verifier for the Access Transparency transparency log (beta), rebuilds each event's leaf, the form committed in the log, from the event's fields. When that rebuild is impossible it exits with status `1`. Examples include a documented field holding something other than a string, a field name appearing twice, and a `type` that is missing or is an unrecognized variant of an Access Transparency type (the types are `anthropic_access` and `cmek_preserve`). Rows of unrelated activity types are merely skipped by `events FILE`. Storing events exactly as served keeps the merger from introducing these faults.